Switching to the parent organization's key does not bring back current results for an organization that has its claude.ai Security posture page turned off; only turning the page on does. A page that is still on is no guarantee either. For some organizations the call fails although they are on Claude Enterprise, have Security posture available, and sit under a parent with the Compliance API enabled. In both cases the Security posture results endpoint returns 404.